**One continuation per response `id`**

Every turn of a message thread (beta, Claude Messages API) points back to the response before it through `previous_message_id`:

```json
"thread": {"type": "continue", "previous_message_id": "<previous id>"}
```

That `id` is good for a single continuation, so a client should always move on to the newest `id` in the thread. A client that missed the newest response has no such `id` to use, and it starts again with a create request that carries the entire conversation. Pointing at an `id` that was already used produces a 400 error with the `error_code` `thread_already_continued`.